**Three places to look when a turn goes wrong**

Catching refusals and failed turns takes three signals once a Claude Managed Agents (beta) session uses async tools, the option that lets the agent continue working during tool calls. One is a separate event type, `session.error`. Another is a field on idle events, `stop_details`, which appears as `stopDetails` in Java and PHP and as `StopDetails` in C# and Go. These two are read in addition to the field that an existing client may already check, `stop_reason`, which can't be relied on by itself.